Out of habit, a developer building a wedding-toast generator fills in the Claude request the way she fills in most Rust data: type name, braces, a list of fields. The compiler rejects it, and she still has to add an instruction keeping the toasts short.

Struct literals don't compile for the types in the Anthropic Rust SDK (the `anthropic` crate, in beta). Requests to the Claude API are put together with methods. Every optional field has a setter that carries the field's own name, so the system prompt is set with `system`:

```rust
use anthropic::types::messages::{MessageCreateParams, MessageParam};

let params = MessageCreateParams::new(
    "claude-opus-5-6",
    [MessageParam::user("Write a toast for Ana and Joel.")],
    16000,
)
.system("Be brief.");
```

Some types have several required fields. Those provide `builder()` to begin and `build()` to finish.